# Planning memo: trying out MCP Apps in a new MCP client

A team building its own Model Context Protocol (MCP) client wants it to display MCP Apps, the interactive HTML interfaces that servers return for rendering in the chat. The memo settles how to add support and what to run afterwards.

**What users will open.** MCP Apps are well suited to exploring complex data, configuring with many options, viewing rich media, real-time monitoring and multi-step workflows. The client should therefore expect maps, forms, viewers, dashboards and review queues.

**How to add support.** Client developers have two options. One is a framework: the `@mcp-ui/client` package provides React components for rendering and interacting with MCP Apps views in the host application. The other is to build on the App Bridge module in the MCP Apps SDK. The team's client is a React application, so it will evaluate `@mcp-ui/client` first and keep App Bridge as the alternative.

**What to run.** The modelcontextprotocol/ext-apps GitHub repository includes ready-to-run examples. The first trial covers two of its groups.

- Media: `pdf-server`, `video-resource-server`, `sheet-music-server` and `say-server`, the last of which does text-to-speech.
- Utilities: `qr-server`, `system-monitor-server` and `transcript-server`, the last of which does speech-to-text.

For each example, the tester connects the server, triggers its tool from the conversation and records whether the interface renders and responds in the new client.